**Python, `anthropic` library: how do I print Claude's text as it arrives instead of waiting for the whole reply?**

Stream the response. Call `client.messages.stream()` on your client, then iterate over the `text_stream` attribute of the stream you get from that call. With the stream stored in a variable named `stream`, the loop is:

```python
for text in stream.text_stream:
    print(text)
```

Each pass through the loop handles text from the streamed Claude response. This method and attribute pair was the reference answer for streaming in the evaluation data of the Claude Cookbook's retrieval augmented generation guide, published July 2, 2024. Keep in mind that a streaming Claude API response may send an `overloaded_error` event during periods of high usage.